Anyone who wants a Haiku model and also wants to control when a conversation gets summarized has exactly one listed version on Google Cloud and Microsoft Foundry. The answer is the same across Microsoft Foundry (hosted on Azure), Microsoft Foundry (hosted on Anthropic) and both Claude Models on Google Cloud offerings, Google managed and Anthropic managed. For the on-demand compaction beta of the Messages API, sent with `compact-2026-09-04`, that version is Claude Haiku 5.5.